**Showing what the agent says and does**

Ingrid is building a command-line tool for her game studio's asset pipeline. While Claude works remotely, she wants the terminal to print its words, name each tool that it picks, and signal when it stops.

A managed agent on Claude Platform, an agent loop on Anthropic's infrastructure, reports through an event stream. Three event types cover her needs: `agent.message` carries Claude's text, `agent.tool_use` names the chosen tool, and `session.status_idle` means the agent has stopped and is waiting for input. In the Python SDK, with `client` and `session` already created:

```python
with client.beta.sessions.events.stream(session_id=session.id) as stream:
    # send the kickoff user.message here, after the stream is open
    for event in stream:
        if event.type == "agent.message":
            for block in event.content:
                if block.type == "text":
                    print(block.text, end="", flush=True)
        elif event.type == "agent.tool_use":
            print(f"\n[tool] {event.name}")
        elif event.type == "session.status_idle":
            print("\n--- Agent stopped ---")
            break
```

Idle may not mean finished, so Ingrid checks `event.stop_reason.type` before treating the work as done.